With the prompt written and the interface finished, a climbing gym chain's route-recommendation app has one gap left. It is built on the Messages API, and the route database is exposed through a Model Context Protocol (MCP) server on the gyms' private network, which has no public endpoint. The developer expected to switch on a setting and finish by Friday.

The feature he needs is an MCP tunnel, which gives Claude a path to a private MCP server through connections that start inside the network. On Claude Platform, MCP tunnels are in research preview, so there is a step before any setup: he has to request access to the research preview. The same requirement applies to agents built with Managed Agents. Claude Enterprise, which serves members working in claude.ai, has a separate route, in which the organization asks its Anthropic account team for access.